**I always took `requires_action` in Claude Managed Agents to mean everything is frozen until I answer all the calls, so I queue user messages until then. Still right with async tools?**

That assumption doesn't hold in a session with async tools, the beta Managed Agents setting that lets the agent work while tool calls are open. After an idle event with `requires_action`, the thread can return to `running` when you have answered only some of the calls, or even when you have sent nothing at all. Write your client to expect that transition.

You can also drop the queue. Send messages while calls are still open: the agent can respond before a call's result arrives, although that ordering isn't guaranteed.